# How to work with auto mode blocks and Bash prompts in Claude Code

These steps reflect changes made in Claude Code 2.1.353 (December 18, 2026) to auto mode and to the Bash permission prompt, which is the question Claude Code asks before it runs a shell command.

1. **Write your block rules in settings.** Block rules are the entries under `permissions.deny`, `autoMode.soft_deny` and `autoMode.hard_deny`. Version 2.1.353 changed auto mode to show these rules to Claude so that Claude runs into them less often. The change covered every provider.

2. **Read the description when a command is blocked.** The prompt that follows an auto mode block was improved to include Claude's description of the command. Compare that description with what you asked for before you answer.

3. **Don't expect that prompt after every block.** It comes up only when auto mode gives a reason for the block.

4. **Check the folder before approving a recursive delete.** A relative path means different things depending on where a command runs. The release improved the Bash permission prompt so that it shows the folder the command runs in for a command like this:

   ```bash
   rm -rf build
   ```

   Two conditions were stated for this improvement: the `rm -r` is on its own, and the path is relative. Look at the folder shown and confirm that its `build` directory is the one you mean to remove.